**Walking a memory store's history page by page**

Reading all of a memory store's versions through the Claude API takes a loop. Make the first request with no `page` parameter, copy the `next_page` value from the response into `page` on the following request, and stop when the response shows:

```json
{ "next_page": null }
```

Each response's `data` array carries `memory_version` objects newest first, ordered on `created_at`, and versions with the same timestamp are ordered by `id`. This paging scheme belongs to the beta List Memory Versions endpoint, `GET /v1/memory_stores/{memory_store_id}/memory_versions`.